**Decision guide: which topics to recheck when a coding agent changes Claude model**

Find the model you are adopting, then review the parts of your agent's prompt that match the topics in that model's prompting guide. The lists name the topics most relevant here and are not all complete.

**Adopting Claude Fable 5.1 or Claude Mythos 5.1.** Relative to Claude Fable 5, check tool-call batching in agent loops, passing thinking blocks back unchanged, search triggering at low effort, finishing long tasks, user-facing progress updates, effort levels, formatting and writing density.

**Adopting Claude Fable 5.2 or Claude Mythos 5.2.** Relative to earlier models, check code ownership, approvals, subagent delegation, caution that builds up, final reports, and prompts and harnesses designed for earlier models.

**Adopting a Sonnet model.** Claude Sonnet 5 departs from Claude Sonnet 4.6 in literal instruction following, tool use triggering, response length, and design and frontend defaults. Claude Sonnet 5.5 departs from Claude Sonnet 5 in tool-call handling, tool use in chat, initiative and scope, running without up-front thinking, JSON output on reasoning tasks and complex visual inputs. The Claude Sonnet 5.6 guide addresses unrequested changes, reducing thinking, research and long agent tasks, computer use, progress updates and reports, system prompt rules and formatting instructions.

**Adopting an Opus model.** Claude Opus 5 departs from prior Opus models in task scope and over-verification, subagent control, self-correction, response length and verbosity, written deliverable length and user-facing progress updates. Claude Opus 5.5 departs from Claude Opus 5 in prompts written for thinking disabled and in tools for complex visual inputs. Claude Opus 5.6 departs from Claude Opus 5.5 in research and long agent tasks, progress updates, and the detail and length of written work.